Once you've clicked **I've granted access** for an AWS account or a Google Cloud project, you may be asked to state the account's purpose before verifying the link. Anthropic's Verification Portal offers exactly two replies. One covers tools for you or your team and is labeled **Internal use**. The other covers a product or service for people outside your business and is labeled **Customer use**.